**When is uninstalling an MCP tunnel's Helm release right?**

Only one situation calls for removing the release to rerun setup on a Claude Enterprise MCP tunnel: the first install failed, so `helm history mcp-tunnel -n mcp-tunnel` lists nothing but a failed revision 1. Then `helm uninstall mcp-tunnel -n mcp-tunnel` preserves the `mcp-tunnel` Secret, and you reinstall the chart. Otherwise the release remains: rerun a failed `helm upgrade` unchanged, or apply the change. Installs with another name use it in these commands, and research preview tunnels must run 3.0.0 or newer. Applying a change with your own certificate authority (CA) runs setup when `-f values.yaml` is followed by `--set setup.force=true`.